**Lab: caching a long style manual with the Anthropic Python SDK**

*Goal.* Build a chat helper that answers questions about a lengthy house style manual without having the Claude API process the manual afresh on every turn.

*Why caching fits.* Prompt caching reduces cost and latency because the API resumes from a prefix it has already cached. Prompts with large background material, many examples, consistent instructions for a repeated task, or a long multi-turn history all benefit. This helper has both bulky context and a growing conversation.

*Code.* Automatic caching needs one top-level argument, placed next to `model`, `max_tokens`, `system` and `messages`:

```python
import anthropic

client = anthropic.Anthropic()
manual = open("style_manual.txt").read()
history = [{"role": "user", "content": "When do we capitalize job titles?"}]

response = client.messages.create(
    model="claude-opus-5-6",
    max_tokens=1024,
    cache_control={"type": "ephemeral"},
    system="Answer questions using this style manual:\n" + manual,
    messages=history,
)
print(response.usage.model_dump_json())
```

*What the first call does.* The API looks for this prefix among recent queries and finds nothing. It processes the whole prompt and caches the prefix once the response starts. The cache breakpoint, which marks the end of the prefix, is set on the last cacheable block.

*What the entry contains.* It covers the request in a fixed order: `tools` (none here), `system`, then `messages`, up to and including the breakpoint block. The manual is cached as part of that sequence and not as a standalone piece.

*Next step.* Append Claude's reply and a second question to `history`, then call again within the default 5-minute lifetime. The earlier content is reused from the cache without further code, and the breakpoint advances to the new last cacheable block. Compare the two printed usage objects.